**Suppose the marketplace owner swaps the command after I've read the approval prompt in Claude Code. Could a different script run than the one I accepted?**

No. When Claude Code asks you to accept a plugin entry's `headersHelper` (the command that generates HTTP headers for the archive download), it runs only the command it showed you, for the archive URL it showed you. If either the command or the URL changed in between, Claude Code refuses the install or update.

The query string gets special treatment. A change in the query string alone normally doesn't count as a change, so the operation proceeds. In the VS Code extension, or when you accept with `--accept-command`, a query-string change does count and leads to a refusal.